The MCP Progressive Disclosure Working Group has two explicit limits on its power. First, it has no authority to approve changes to the Model Context Protocol (MCP); its recommendations flow through the SEP process instead. Second, it issues no implementation mandates: the group can document patterns for organizing primitives such as Tools and Resources, but it cannot require specific behavior from a client or a server.